Scanned catalog cards at a natural-history museum go through a text-recognition job that runs for many minutes. The developer of the collections assistant answers that call early and has started drafting a home-made tool so that Claude can sit idle until the text arrives.

No draft is needed. Async tools on the Messages API come with a wait tool, which Claude calls when it has nothing else to do or say until a result arrives. Its smallest entry in `tools` has two fixed values:

```json
{ "type": "wait_20261101", "name": "wait" }
```

Only two optional properties are accepted: `max_wait_seconds`, the longest that one wait can last, and `cache_control`, as on any tool. Other optional tool properties, such as `strict`, return a 400 error. The application answers the wait calls. The model must be Claude Opus 4.8 or newer; an older model returns a 400 error.